**Q: Last week I worked through a problem with Claude and now I can't find it. Can Claude dig through my old chats in Claude Desktop on 3P, and does all of that stay on my computer?**

Claude can look, provided you have Claude Desktop 19.56994.0 or later. In that version range, Claude Desktop on third-party (3P) lets Claude search your earlier chats and tasks on the device. What it finds doesn't all stay local, however. Whatever Claude reads from those earlier chats and tasks becomes part of the current conversation, and the conversation goes to your organization's inference provider, the service configured to run the model.